**The voice language setting in the Claude apps**

The voice language setting controls the language of voice mode, Claude's spoken-conversation feature. On mobile, go to Settings > Voice and dictation and tap "Language" under Voice mode. On the web and desktop, go to Settings > Capabilities and find Voice > Spoken language. If Voice isn't there, the setting is in Settings > General under Voice > Language. Languages other than English are in beta.